To bring Zoom co-browsing into a customer's page over the CDN, the page loads a script whose address contains the app's SDK Key and ends in `js/2.13.2`:

```
https://us01-zcb.zoom.us/static/resource/sdk/${ZOOM_SDK_KEY}/js/2.13.2
```

The host is `us01-zcb.zoom.us`, and the placeholder `${ZOOM_SDK_KEY}` is filled with the public SDK Key. In the customer example from the zoom-cobrowse-sdk skill of the partner-built Zoom plugin, the Zoom Cobrowse SDK loaded this way is reached through the global `ZoomCobrowseSDK`.